Tomasz maintains a large data pipeline where the scheduling code is the tricky part and most of the rest is routine. He wants his AI assistant to get an overview of the project, yet he worries that a general survey will skim past the one area where mistakes cost him whole nights of reruns.

Claude Code's `/init` command handles both needs. It scans the codebase and generates CLAUDE.md, a file that is automatically included as context in future conversations. The generated file includes build commands, coding guidelines and project-specific patterns that Claude should follow. When running `/init`, Tomasz can add special directions for areas he wants Claude to focus on, so he tells it to pay close attention to the scheduling code. The result is a CLAUDE.md covering how to build the project, how to write code for it and which patterns to respect.